**Q: Whenever I ask an AI about my research, the reply is bland textbook material, and next time I have to explain my project all over again. Is AI just not good at specialized science?**

Missing context is a likely cause. The Claude Academy course AI Fluency for Scientists (beta) teaches that AIs tend to give generic answers unless they have context about your work. Its part titled "Give AI the context and goals it needs" addresses both of your complaints: it covers what an AI needs to know to be helpful, and how to make that context persist between sessions. You finish it with an AI that already knows your research, methods and goals, plus five experiments to try with it.